Kwame, an IT administrator at a publishing house, is filling in settings for a Claude Gateway deployment. He does not yet have the sign-in client's secret and asks whether he can leave it blank and add it later.

He cannot, in the Claude Gateway Terraform (Cloud Run) example from the anthropics/claude-code repository. Its `terraform.tfvars` file sets `project_id`, `region`, `image_tag` and `oidc_client_secret`, among other inputs. The `image_tag` value is set after the container image has been built and pushed.

`oidc_client_secret` is required. Terraform creates the secret and its version from that value, and the Cloud Run service mounts `latest` of the secret. With no version present, the deploy fails. Kwame therefore obtains the client secret first, writes it into `terraform.tfvars` next to the project, region and image tag, and only then runs the full `terraform apply`.